Deleting a resource block from the Enterprise Frontier Safeguards (EFS) Terraform file is the dangerous way to stop managing Claude's Amazon S3 storage, because the following apply destroys whatever that block described. The safe order starts with `terraform state rm` for each resource you want to keep. As long as the blocks for the key, the bucket, the bucket's settings and its policy stay in place, no plan that deletes or replaces them is accepted, and a plain `terraform destroy` is refused too. The marker responsible for that refusal is `prevent_destroy`.